If the stored IP allowlist changes between your read and your write through the Claude Admin API (beta), the version in your request is out of date. A fresh read, with your edit reapplied and then resent, resolves the resulting error, 409 `ip_allowlist_version_mismatch`. A different conflict occurs when your request arrives during some other change to the organization. Here a pause of a few seconds before sending the request again is the remedy, and the error is 409 `ip_allowlist_busy`.